**I learned structured outputs in the Anthropic Java SDK back in November 2025, and as far as I remember the format goes in `output_format`. Is that still how it's sent?**

That changed in a later release. The Anthropic Java SDK first added support for the structured outputs beta in version 2.11.0 (2025-11-14). Version 2.12.0 (2026-01-29) then added support for Structured Outputs in the Messages API, added `output_config` to the message create params, and migrated to sending the message format in `output_config` rather than `output_format`. So on 2.12.0 the place for the message format became `output_config`, and `output_format` is the field that the SDK migrated away from.